Oleg maintains a Model Context Protocol (MCP) SDK and learns that attackers are already using a hole in it. His instinct is to write the patch quietly and tell project leadership when it is done.

MCP does not allow that delay. Maintainers who learn of an actively exploited vulnerability or a severe incident must follow the EU Cyber Resilience Act (CRA) escalation rule. Oleg has to notify a Core Maintainer or Lead Maintainer immediately in `#security-disclosures` on Discord while he fixes the problem. The notice and the fix happen in parallel, so he posts in the channel at once and keeps working on the patch. The Core Maintainer or Lead Maintainer whom he notified then works with the Linux Foundation CRA steward.